Debugging a wrong estimate from a moving company's quote calculator, an engineer wants to read how the model arrived at the truck size. She enabled thinking on Claude Sonnet 4.6 through the OpenAI Python SDK, dumped the whole response object, and found only the final answer.

Nothing is broken in her code. The OpenAI SDK compatibility layer, which lets an OpenAI client talk to the Claude API, leaves Claude's thinking out of its responses. That holds whether thinking was switched on explicitly or is on by default, as it is for Claude 5 and later models and Claude Mythos Preview. The native Claude API behaves differently and can return summarized thinking. To inspect the reasoning behind a quote, she should send those requests through the native Claude API, which is also the route to the full Claude API feature set.